The Team Chat sample comparison in the partner-built Zoom plugin, part of Anthropic's knowledge-work-plugins repository, has a "What to Compare" list with five items for weighing Zoom Team Chat or chatbot samples. They are OAuth flow type and token handling, webhook signature verification approach, message card rendering support, persistence model, and local development strategy. For persistence model it names in-memory, file or database. For local development strategy it names tunnel, mock events and replay fixtures.